A backend engineer is three days into moving her company's login system to OAuth. Each morning she opens a new Claude Code session and pastes in notes about where she left off, since she has also run several unrelated sessions in between.

Naming the session removes that chore. Inside the Claude Code session, she runs:

```text
/rename oauth-migration
```

On a later day, she picks it back up from her shell by that name:

```bash
claude --resume oauth-migration
```

There is also `claude --continue`, which resumes the most recent session. That works when the migration was the last thing she touched. If she fixed an unrelated bug in another session the evening before, `--continue` would return to the bug fix, so the named `--resume` is the right choice for work that spans several days.